Priyanka, a web designer, maintains a stationery client's Shopify site. The newsletter box on one page asks for six pieces of information, and few visitors complete it. The client wants more subscribers, and wants them to be worth having.

The shopify-embedded-forms skill applies here. It comes with Shopify Sales & CRO Skills - Automations.app, a plugin listed in the Claude marketplace. The skill improves or drafts an embedded signup form, one built into the page, and the form is tied to a verified Shopify storefront page.

Since a form already exists, Priyanka would use the skill to improve it, though it can also draft a new one. The skill is used for form placement, field reduction, opt-in copy (the wording that invites people to subscribe), accessibility and measuring signup quality. Field reduction addresses the six questions, and measuring signup quality addresses the client's second wish.